A studio is retiring a prototype that wrote dialogue for a mobile adventure game. The producer asks for a short note on what the teardown does, and the developer's draft says "everything gets deleted." That draft is accurate for only one of the two resources.

With the Anthropic Terraform provider (beta), `terraform destroy` treats these Claude Managed Agents resources differently:

* `anthropic_beta_environment`, which defines where an agent's tools run: the environment is deleted.
* `anthropic_beta_agent`, which bundles a model, a system prompt, and tools: the agent is archived.

The note should therefore say that the prototype's environment is deleted and its agent is archived. To reach that point, the developer first turns off deletion protection, which is on by default. He adds `deletion_protection = false` to both resource blocks, runs `terraform apply`, and then runs `terraform destroy`.